**Why a Claude Agent SDK agent may return no schema-valid JSON**

An overly complex schema, an ambiguous task, and an exhausted retry limit are the typical reasons an agent fails to deliver JSON in the shape you asked for. The SDK checks the agent's answer against your JSON Schema and re-prompts on a mismatch, but those attempts to correct validation errors are limited. This behavior belongs to the structured outputs feature of the Claude Agent SDK, available in TypeScript and Python. When no valid output remains after multiple attempts, the result message has the subtype `error_max_structured_output_retries`.